A surveying company wants its map-processing agent's commands executed by a worker that the company starts itself. The developer needs an environment for that worker to serve and a credential for it to present to their self-hosted Claude Managed Agents server.

Both come from the admin CLI, `cma-server-admin`, and not from the Claude Console. The CLI is at the top of the release archive, so she runs the command from there, with `ANTHROPIC_API_KEY` holding the server API key:

```bash
echo "$ANTHROPIC_API_KEY" | ./cma-server-admin bootstrap \
  -base-url http://127.0.0.1:8400 -name my-env -key-file -
```

That `-base-url` suits workers on the machine that runs the quickstart stack. The command creates an environment and an environment key. It prints the worker's settings, a command that starts a worker, and the key's ID and expiry. The key appears only once, so she stores it immediately.